A developer building a trip-planning assistant gives Claude several lookup functions, one for weather, one for flights and one for hotels. She wants the model to consider which function suits each question and to weigh what comes back, instead of calling something on reflex.

The Claude API allows thinking and tool use in the same request. Thinking is the reasoning Claude does before it answers; tool use is Claude calling functions defined in `tools`. Combined, they let Claude reason about which tool to pick and how to handle the results. In the Python SDK, she sets both parameters, where `weather_tool` is a definition with `name`, `description` and `input_schema`:

```python
response = client.messages.create(
    model="claude-opus-5-6",
    max_tokens=16000,
    thinking={"type": "adaptive", "display": "summarized"},
    tools=[weather_tool],
    messages=[{"role": "user", "content": "What's the weather in Lisbon?"}],
)
```

With adaptive thinking, Claude Opus 5.6 decides when and how much to think, so a simple request may return no `thinking` block.